**Does Claude Tag's AWS role connection work with GovCloud?**

It doesn't. Roles in AWS GovCloud (US) can't be connected to Claude Tag, and neither can roles in AWS China. The role has to live in an AWS account in the standard AWS partition.

In that account, you or whoever manages it must be able to create two things: an IAM identity provider, which lets AWS accept Claude's identity tokens, and an IAM role, which Claude signs in to with those tokens. Check both the partition and those abilities before starting the setup in the **Cloud roles** section of the **Federated agent access** page.